Planned is the second of four levels in the example maturity model in Anthropic's code modernization playbook, one step above Ad hoc. At this level, annual projects target specific systems, and teams give their initiatives budgets and timelines. The playbook notes two weaknesses. The choice of systems reflects politics over business value, and the efforts remain siloed, so that "each project reinvents the wheel."